Unenforced values are a known gap in Claude API structured outputs, which otherwise make Claude's response follow a schema. The API doesn't enforce string lengths, and it doesn't enforce some nonstandard JSON Schema keywords. Application code has to check those values itself. The gap covers both features under structured outputs: JSON outputs, configured with `output_config.format`, and the tool inputs produced under strict tool use, configured with `strict: true`.